`cobrowsesdk-auth-endpoint-sample` is Zoom's official auth endpoint sample for the Cobrowse SDK, hosted at github.com/zoom/cobrowsesdk-auth-endpoint-sample. It serves as a token server for signing JSON Web Tokens. The Zoom plugin's get-started guide sets it up by cloning, installing dependencies, writing a `.env` file with the SDK Key, SDK Secret and port 4000, and starting the server:

```bash
git clone https://github.com/zoom/cobrowsesdk-auth-endpoint-sample.git
cd cobrowsesdk-auth-endpoint-sample
npm install
cat > .env << EOF
ZOOM_SDK_KEY=your_sdk_key_here
ZOOM_SDK_SECRET=your_sdk_secret_here
PORT=4000
EOF
npm start
```